**Where Claude's Word-document instructions live in the Agent SDK demos**

Creating new Word files, modifying their content, working with tracked changes, adding comments, keeping formatting intact and pulling out text are all tasks that one skill file in Anthropic's anthropics/claude-agent-sdk-demos repository describes for Claude. That file, `resume-generator/.claude/skills/docx/SKILL.md`, belongs to the resume-generator demo and defines a skill named `docx`. The skill is marked as proprietary, and anyone wanting the complete license terms is pointed to LICENSE.txt.